**Q: Will the Claude Security plugin's early reachability audit flag every renegotiation or repeated hello as a bug?**

No. In the early reachability audit, stage 2 of the attack-surface-analysis skill in the Claude Security plugin for Claude Code, a repeated hello, renegotiation, or re-keying counts as a gap only where the protocol forbids the repetition. These cases fall under the shape called "out-of-order and repeated transitions." It covers transition messages accepted in an order the protocol forbids, and transition messages accepted again where the required ordering permits the transition only once, so that code meant to run once is re-entered. A protocol that allows re-keying more than once does not produce a finding merely because the implementation accepts a second re-key.